### Can someone read our MCP tunnel traffic, or only break it?

*I assumed the worst case for a stolen MCP tunnel credential in Claude Enterprise was downtime. A colleague says it's eavesdropping. Who's right?*

Your colleague is. An intruder who takes two things from the tunnel stack, the connect token and a certificate's private key, can run a proxy of their own. Anthropic trusts that proxy, so the intruder can read your organization's requests.

The compromise response in Claude Enterprise is built around that threat. It doesn't try to repair the tunnel in place. The compromised tunnel is shut down, and a replacement takes over from it.